**`pointers` in `claude-code/shader`**

`pointers` is the collection a Claude Code mod's shader loops over to react to input on a backdrop in the Desktop app's Code tab (Claude Code v2.1.326 or later). It contains the mouse, each finger, and, for one second, every pointer that lifted. A mouse left still for half a second counts as lifted. Each entry has `at` (its position), `age`, `down`, and `gone`, which counts from 0 to 1 after the pointer lifts.

```typescript
for (const pointer of pointers) {
  const near = smoothstep(200, 0, length(vec2(pixel.point - pointer.at)))
  const fade = min(pointer.age * 4, 1) * (1 - pointer.gone)
  light = max(light, near * near * fade)
}
```